**Deciding whether to start from the Client View (Basic) example in the Zoom plugin**

The Zoom plugin, kept at `partner-built/zoom-plugin` in the `anthropics/knowledge-work-plugins` GitHub repository, is a Claude plugin for planning, building, and debugging Zoom integrations. Its Meeting SDK web skill includes a short example file, `skills/meeting-sdk/web/examples/client-view-basic.md`, titled "Client View (Basic) Example". Client View is a way of using the Zoom Meeting SDK on the web that gives the classic Zoom Web Client look. Four questions show whether this example suits a project.

**Is the classic Zoom Web Client look the goal?** According to the example, wanting that familiar appearance is a reason to use Client View.

**Are callback-style APIs acceptable?** The example recommends Client View for developers who are OK with that API style.

**Can the project accept less UI customization?** The example names reduced control over the interface alongside callback-style APIs as something the developer has to be comfortable with.

**Is the smallest possible starting point what is needed right now?** The example describes itself as a minimal "get it to join" shape for Client View. It is meant to be used first, before more configuration is layered in.

When the answers are all yes, the basic example is the intended first step. It is not the complete reference, though. For the full integration and the config knobs, the example sends the reader to `../client-view/SKILL.md`, a path relative to the `examples` directory that holds it.